An invoice check at a screenplay-feedback service turns up a puzzle. One non-streaming request to `claude-fable-5-1` returned a short critique from a backup model, yet the cost includes output tokens from the first model that appear nowhere in the returned text.

This is expected with server-side fallback, the Claude API beta feature (header `server-side-fallback-2026-07-01`) that retries a refused request on another model. Two attempts are billed in this case. The attempt that answered the request is billed, as any answer is. The attempt that began writing and then declined partway through its output is billed as well, and that includes output that a non-streaming response leaves out. The developer can confirm it in `usage.iterations`, which records each attempt: the first model's entry shows the `output_tokens` it produced before declining, even though the response omits that text.